`vault.created`, `vault.archived` and `vault.deleted` are the three vault lifecycle event types in the Claude API's beta webhooks. Each appears as `data.type` inside a `BetaWebhookEvent`, the envelope object for webhook payloads. The data has `vault_id`, the ID of the vault that triggered the event, plus `organization_id`, `workspace_id` and `id`, all strings. The `id` inside `data` is deprecated in favor of `vault_id`.

```json
{
  "type": "event",
  "id": "<unique event ID>",
  "created_at": "<RFC 3339 timestamp>",
  "data": {
    "type": "vault.created",
    "organization_id": "<organization ID>",
    "vault_id": "<vault ID>",
    "workspace_id": "<workspace ID>",
    "id": "<vault ID, deprecated field>"
  }
}
```